**Plan: have agents on self-hosted Claude Managed Agents tag releases and clean up their old branches. Which push setting unlocks that?**

None does. The server always refuses a push that deletes a branch, and any push that changes something other than a branch, tags included.

What you can control is which branches agents push to, through `git.allowed_push_refs` (`CMA_GIT__ALLOWED_PUSH_REFS`). With the setting absent, agents can't push at all. Every entry sits under `refs/heads/`, and the trailing slash matters: `refs/heads/agent/` permits every branch beneath it, while `refs/heads/staging` permits only that branch. Tagging and branch cleanup have to happen outside the agent's pushes.